**Organization `scope` on an `APIKey` object**

`scope` is the field of a Claude API `APIKey` object that records where an API key belongs. When the key has no Workspace, `scope` is `{"type": "organization"}`. Only two kinds of key can have this organization scope: an Admin API key, and a principal-bound API key, meaning one that acts as a User or a Service Account.